Which model does an agent created by a workflow use in Claude Managed Agents (beta)? It uses the same model as the session agent, the agent that the session runs. Its identity comes from elsewhere. The workflow, a program written to run many agents and combine their results, provides the system prompt in place of the session agent's, plus the name and the description. The server fills in a name when the workflow leaves it out. An agent defined this way inside a workflow run is an inline agent.